**Is typing "stop" as a message how you halt an agent?**

*Quick one. A Managed Agents run is chewing through a long task that the user no longer wants. I was going to send the word "stop" as a normal message. Better way?*

Yes, there's a dedicated event. In Claude Managed Agents, `user.interrupt` is the event for interrupting the agent while it's running. `user.message` has a different job: it carries an ordinary message from the user. Both are sent to the session through `POST /v1/sessions/{id}/events`, so your cancel action posts `user.interrupt` to that endpoint and your chat input posts `user.message` to the same place.